The owner of a small ceramics marketplace asked for low running costs, so the developer gave the shop's lead agent one helper and wrote nothing about background jobs. A reviewer flags the config as still allowing large multi-agent runs.

The reviewer is right. In Claude Managed Agents (beta), dynamic workflows let an agent write a program that runs many agents in phases, and they are on by default on the `multiagent_20261001` type. Omitting the `workflows` member leaves them enabled. Only an explicit setting turns them off:

```python
multiagent={
    "type": "multiagent_20261001",
    "subagents": {"type": "enabled", "predefined_agents": [listing_helper.id]},
    "workflows": {"type": "disabled"},
}
```

The distinction matters for cost because each agent in a workflow run uses tokens. If the shop later has hundreds of listings to rework, changing the member to `{"type": "enabled"}` turns workflows back on, together with a session budget and a `system` line saying when to start a run.